An HVAC dispatcher wants her phone agent to ring a customer about tomorrow's service visit, and afterwards she wants to know what was said and how the conversation ended, without listening in live.

The Vapi MCP connector in the Claude marketplace handles both halves. Claude can start outbound calls from her Vapi agents, and it can review calls by listing them and reading their transcripts, summaries and outcomes. The call tools include:

- `create_call`
- `list_calls`
- `get_call`

She asks Claude to place the call from one of her agents in her Vapi account. Later she asks what happened, and Claude lists the calls and reads the transcript, summary and outcome of the one she means.